**Is 30-day retention a recommendation or a hard gate?**

*Planning a rollout of the 5.2 models on the Claude API. Is the retention setting something we can sort out later?*

Sort it out first. Claude Fable 5.2 and Claude Mythos 5.2 are designated Covered Models, and they require 30-day data retention. On the Claude API, a request from an organization or workspace that lacks it fails. Claude Fable 5.1 and Claude Mythos 5.1 carry the same requirement.

Legacy zero data retention (Legacy ZDR) arrangements don't include the two 5.2 models unless Anthropic expressly authorizes it. An organization on Legacy ZDR should either contact its Anthropic account team or configure retention for individual workspaces. Retention details are specified per platform, so check the requirements for any other platform that you deploy on.